# How to Pair an MCP Connection with a Search Skill

In Anthropic's "Skills explained" guide (March 5, 2026), the Model Context Protocol (MCP) connects Claude to data, and Skills, which are folders of instructions and resources, teach Claude what to do with it. Reaching a database or Excel files takes MCP, while a rule like "when querying our database, always filter by date range first" or "format Excel reports with these specific formulas" belongs in a Skill. The guide recommends using both, and its competitive-analysis research agent shows how.

1. **Gather background.** Create a Project (a workspace with its own knowledge base) named "Competitive Intelligence". Upload industry reports, competitor product documentation, CRM customer feedback and previous research summaries, then add project instructions.
2. **Connect the data.** Enable MCP servers for Google Drive, GitHub and web search.
3. **Describe the Drive.** Create a "competitive-analysis" Skill. The sample, written for a made-up company, lists top-level folders such as `/Product/` and `/Research/`, then records naming conventions.
4. **State the search rules.** The sample's conventions and rules read:

```markdown
**Naming conventions:**
- Format: `YYYY-MM-DD_DocumentName_vX`
- Final versions marked with `_FINAL`
- Drafts include `_DRAFT` or `_WIP`

## Search Best Practices

1. **Start broad, then filter** - Use folder context + keywords
2. **Target document owners** - Sales materials from Sales/, not root
3. **Check recency** - Prioritize documents from last 6 months for current strategy
4. **Look for "source of truth"** - Files with `_FINAL`, `_APPROVED`, or in `/Archives/Official/`
```

Step 2 supplies the connectivity, and steps 3 and 4 supply the procedural knowledge.